A hotel's text-message concierge, written in Python for Claude Opus 5.6, texts guests whatever comes first in each reply. On the turn where it connects the spa's booking server, the first item turns out not to be an answer at all.

That is expected when an MCP connector server is added mid-conversation, a Messages API beta that uses `inline-tools-2026-09-15` and one `mcp-client` header (`mcp-client-2026-09-15` or `mcp-client-2026-11-21`). The response opens with an `mcp_tool_listing` block, one for each server whose tool list the API fetched. `content[0]` is therefore a listing, and the reply text comes further along.

Loop over the blocks and branch on `type`:

```python
for block in response.content:
    match block.type:
        case "mcp_tool_listing":
            print(block.mcp_server_name, [tool.name for tool in block.tools])
        case "text":
            print(block.text)
```

For the concierge, the `text` branch is the one that goes to the guest.